The owner of a six-person design shop expects that any sales chat will steer him toward the biggest package on offer. Anthropic's buying agent, a Claude-powered chat built on Claude Managed Agents (beta) that recommends a plan and seat count, often points small teams to the Team plan instead of Enterprise. Carl Johnson, a sales development leader at Anthropic, wrote on September 30, 2026 that the agent does so because Team is the right answer for small teams in some cases. The sales team decided to treat this behavior as a feature. Their reasoning was that a buyer who lands on the right plan instead of being upsold is more likely to stay and have a better experience. Johnson listed the lesson as "Focus on what’s right for the customer."